**After adding `with_response()` in Rust, `.text()` no longer sits where I expect. How do I get Claude's reply out, and what else is in there?**

Chaining `with_response()` before `.await` changes what the call returns. In the Anthropic Rust SDK (beta), you get a value holding the HTTP status, the headers and the body, instead of the bare message. Read the first two with `status()` and `headers()`, then call `into_body()` to reach the message and its text:

```rust
let response = client.messages().create(params).with_response().await?;
println!("{} {:?}", response.status(), response.headers());
println!("{}", response.into_body().text());
```

The method is added to one call at a time, so use it on the requests whose status or headers you want to inspect.